On the shop drawing a lathe is marked "Puma 3", but the maintenance coordinator's records call it "Doosan Puma 3", and he wants to be able to trace one to the other. The floor layout in Anthropic's claude-for-manufacturing plugin keeps both spellings visible in each machine row:

```
| Puma 3 | DOOSAN-PUMA-03 | Doosan Puma 3 | 0.07,0.64,0.16,0.22 | Cell C | clear | confirmed | 2026-11-10 |
```

The first column, `Label`, is verbatim from the drawing, with `?` appended when the row's read mark is `unsure`. The second, `Asset`, is the asset key verbatim from the data, or `-` when the shape is unmapped. The third, `Asset name`, is the asset's own spelling in the data. The `Zone` column, here `Cell C`, must name a zone listed in the section's `Zones` header line.